**Two of our jobs updated the same plugin's installation settings at once and one got a 503. Can I just resend it, or might that apply something twice?**

You can resend it. When simultaneous writes for one Plugin hit Set Plugin Installation Setting (`POST /v1/organizations/plugins/{plugin_id}/installation_settings/{target}`) in the Claude Enterprise Plugins API, the server can return `503` in place of applying a write. That response carries `x-should-retry: true`, and the write is safe to repeat. Wait a second or two, then send the same request again. To avoid these responses, have your jobs send a given Plugin's installation-setting writes one at a time.